An Anthropic MCP tunnel connects Claude to an MCP server inside a private network over an outbound-only connection, and the traffic it carries is encrypted. The tunnel does not authenticate to the upstream server, meaning the MCP server it forwards requests to. If that server requires its own auth, the user supplies it in the same way as for any other MCP server. The `/create-docker-mcp-tunnel` command in the mcp-tunnels plugin states this limit.